Recent sessions, scheduled deployments, and the environments and vaults they use are inspected along with the agent itself when Claude Code compares a Claude Managed Agents (beta) agent with Anthropic's security guide, which it fetches first. The folder you are working in is included too: unless you decline, its files are searched for text resembling a secret key, and only the matching file names are listed. The command for this review, which leaves everything unchanged, is `/claude-api managed-agents-secure` in the bundled `claude-api` skill.